The two template compliance statements in Anthropic's clinical-trial-protocol skill (anthropics/healthcare repository) share the same commitments on Institutional Review Board (IRB) review. The protocol, informed consent form(s), recruitment materials and all participant materials will be submitted to the IRB for review and approval. Both the protocol and the consent form must be approved before any participant is enrolled. Any amendment to the protocol requires IRB review and approval before the changes are implemented in the study.